SEP-3415, the Events extension for the Model Context Protocol (MCP) created 2026-10-05, lets clients subscribe to things that happen in upstream systems, and it defines no unified consistency model at the MCP layer. The upstream systems it connects to, such as Gmail, Slack and PagerDuty, each come with a consistency model of their own. A single model covering backends this different would be either too weak to be useful or too strong to implement. A server that needs stronger guarantees can implement them itself.